`version`, when a deployment's `agent` argument sets it, has to change along with the agent as you move that deployment in the Anthropic Terraform provider. The move takes two applies, because destroying an agent permanently archives its deployments. In the first, add a resource block for the new agent, update each deployment's `agent` argument and `version`, and turn off deletion protection on the old agent. Wait for that apply to succeed. The second apply removes the old agent's resource block.